A university IT administrator retired an old identity provider last term and asked a colleague to archive its registration with Anthropic. Now she wants confirmation that the step was done, without digging through old chat threads.

The Claude Compliance API keeps that record. Its activity feed, `GET /v1/compliance/activities`, logs `platform_federation_issuer_archived` when an OIDC federation issuer is archived. A federation issuer is an external identity provider registered so that federation rules can trust it for workload authentication.

```
GET /v1/compliance/activities?activity_types[]=platform_federation_issuer_archived
```

In each result, `federation_issuer_id` holds the tagged ID of the issuer that was archived, and she compares it with the ID of the retired provider. The `actor` field shows who did the archiving, and the optional `created_at` field supplies the time.